**`tool_result` travels under the `user` role**

A `tool_result` block reports a tool's output to Claude, and the Messages API receives it inside a message whose `role` is `"user"`. Directly ahead of that message sits the assistant's previous response, the one containing the `tool_use` block that requested the call. Including it gives Claude the full history.

```python
# Python SDK: last two entries of messages
{"role": "assistant", "content": response.content},
{"role": "user", "content": [
    {"type": "tool_result", "tool_use_id": tool_use.id, "content": json.dumps(result)}
]},
```

`response` is Claude's tool-calling reply, `tool_use` is the call inside it, and `result` is what the tool returned.